Amara is building a planning assistant for people renovating their homes. A customer checks in on Monday, disappears for four days, then returns expecting to continue the same conversation. A container left running all week sits mostly unused.

The Claude Agent SDK's hybrid session pattern is meant for sessions that span many interactions but sit idle between them. It uses ephemeral containers that hydrate from a `SessionStore` on startup and persist updates back to it. A `SessionStore` is an adapter that mirrors session transcripts to durable storage, and the pattern requires one. The container spins down while idle and spins back up when the user returns.

Amara's product resembles one typical workload, a personal project manager with intermittent check-ins. Deep research that pauses and resumes over hours also fits, as does a customer support agent that loads ticket history across interactions.